**Q: With both Shopify and Stripe connected, I'd expect Anthropic's report-builder skill to take revenue from just one of them rather than adding them together. Is that how it works?**

A: Yes. The report-builder skill in the Small Business plugin lists double-counting among the sanity checks to run before showing results. A Shopify order and its Stripe settlement are one sale, so adding the order to the settlement would count that sale twice.

When both sources are connected, the skill tells Claude to pick one as the revenue source and to note which one it picked. The owner can then see whether the revenue figure came from Shopify or from Stripe.